A book club organizer keeps the group's reading notes on a shared board in Padlet. This month she wants to reply to a member's post, keep a heated thread civil, invite two newcomers by email, and change the board's password.

All four jobs fall within what the Padlet connector for Claude offers. For the conversation itself, users can comment on posts and moderate discussion; `add_comment_to_post` and `delete_comment` are among the tools. For access, users manage sharing settings by modifying permissions, passwords, collaborators, and email invitations.

One caution applies to the cleanup. Deleting a comment, or removing a collaborator or an invitation, is irreversible, and the connector annotates those operations as destructive so the assistant confirms with her before proceeding.